To investigate why Claude Desktop on third-party (3P) read a configuration but can't use it, which the app signals with a configuration error, either open **Help → Troubleshooting** or read the log on disk. Windows keeps that log at `%LOCALAPPDATA%\Claude-3p\Logs\main.log`. On Linux it is found at `~/.config/Claude-3p/logs/main.log`, and a macOS device has it at `~/Library/Logs/Claude-3p/main.log`. On all three platforms, this file is the application log.